**Retiring a Claude Tag Bundle's GitHub access completely**

An admin who wants a Bundle to hold no repository access needs claude.ai as well as the API. A Bundle retains grants that its lists omit: personal account repositories, a GitHub Enterprise host on a non-443 port or configured twice, disconnected GitHub organizations, and repositories the GitHub App no longer reaches. This body clears only what is listed:

```json
{"repositories": [], "read_only_repositories": []}
```

The API can drop just the last kind, by adding an `owner/*` entry for the GitHub organization concerned. The request is Update Bundle Repositories in the Claude Tag API, a beta limited to Claude Enterprise organizations.